**Q: I edited the agent file in the Sentry triage quickstart for Claude Managed Agents and published a new version with `ant apply`. Anything I should double-check before the next scheduled run?**

Check the tool permissions. The quickstart advises opening the Managed Agents Console after `ant apply` publishes a new agent version and confirming two things: the four Sentry MCP tools (`search_issues`, `search_events`, `get_sentry_resource`, `analyze_issue_with_seer`) are still enabled with **always allow**, and the rest remain disabled.

The reason is that a scheduled run has no one to answer an `always_ask` prompt, the setting that waits for a person's approval. If a permission drifts back to the platform default, the session parks instead of writing the `TRIAGE_REPORT.md` report.